**Coding with Claude from VS Code, Cursor, or JetBrains**

Developers who prefer an editor such as VS Code, Cursor or another VS Code fork, IntelliJ, or PyCharm can reach Claude models there under an individual Pro, Max, or Ultra subscription. The product that does this is Claude Code, which the plan covers in supported IDEs as well as in the terminal, with one set of Claude credentials for both. Editor usage has no allowance of its own; it draws down the same limits that Claude and Claude Code share.